`file_id` references let a Claude API conversation accumulate images while its request payloads stay small. A `file_id` is the value that the Files API returns after an image is uploaded, and an `image` block can cite it in place of base64 data. Because multi-turn chats and agentic workflows resend their history with each request, the reference suits them better than embedded bytes do. Amazon Bedrock and Claude Models on Google Cloud (Google managed) do not offer it, since base64 is their only image source.